# How to install a Claude Code plugin with a headersHelper from a script

A plugin's `marketplace.json` entry can set `headersHelper`, a command that Claude Code v2.1.238 or later runs to produce the HTTP headers for the plugin's archive download. Normally a person approves it. On every single-plugin install or update through `claude plugin install`, `claude plugin update`, the plugin's own view in `/plugin`, or the **Manage plugins** dialog of the VS Code extension (version 2.1.290 or later), Claude Code displays the command and the archive URL and waits for acceptance before running anything.

A non-interactive shell has nobody to answer, so give the acceptance as a flag.

**Accept the entry's command:**

```bash
claude plugin install my-plugin@your-marketplace --yes
```

**Accept only a command you have already seen:**

1. Run the install with `--json`, read the command it displays, and note the `sha256` it reports.
2. Run it again with `--accept-command` and that value.

```bash
claude plugin install my-plugin@your-marketplace --json
claude plugin install my-plugin@your-marketplace --accept-command <sha256>
```

Both flags also apply to `claude plugin update`.

Claude Code runs only the command it showed, for the archive URL it showed. If the marketplace entry's command or URL changes between display and execution, the install or update is refused. A difference confined to the URL's query string is normally ignored, but it counts as a change with `--accept-command` and in the VS Code extension.

Install such a plugin by itself. For any operation other than a single-plugin install or update, Claude Code skips the entry's command and doesn't download the archive, so an installed plugin keeps its version and an uninstalled one remains uninstalled.